**I printed `response.usage` after setting `task_budget` on a Claude request and can't find the remaining budget. Which property am I missing?**

There isn't one. With task budgets (beta, header `task-budgets-2026-03-13`), only the model sees the countdown of tokens left in its agentic loop. Claude API responses have no remaining-budget field, the `usage` object holds no `task_budget` information, and the SDK offers no accessor for it.

For client-side tracking you have two options. You can add up token usage across all the requests that make up your loop. Alternatively, when carrying a budget across compaction, you can pass your own figure forward in `remaining`, the optional `task_budget` field for a remainder brought over from a prior request.